**I'm scoping work for Claude Fable 5.2 on Amazon Bedrock. Where do I look up what it can't do there?**

Go to the documentation page for the `bedrock-runtime` endpoint. Amazon Bedrock serves Claude Fable 5.2, and likewise Claude Mythos 5.2, through that endpoint and no other, so the features that page lists as lacking are the ones these models lack. Bedrock's overall feature list does not decide the question for them. Automatic prompt caching is the one exception: for that feature, follow Anthropic's platform availability table instead of the endpoint's page. The table marks automatic caching as GA on Bedrock and notes that top-level `cache_control` returns a 400 on `bedrock-runtime`, where explicit breakpoints are required.